**How many `fallback` blocks a response contains**

The `fallback` block (`BetaFallbackBlock`) in a beta Messages API response marks a hop, meaning a handover from one model to a fallback model. One such block appears for each hop at which a preceding model actually ran during this turn and declined. Both conditions matter. If no preceding model ran and declined in the turn, there is no boundary to mark, and the response from `POST /v1/messages` carries no `fallback` block at all.